The "Messages Not Sending" entry in the Zoom plugin's team-chat troubleshooting guide gives one check for Zoom Team Chat messages that fail to go out: confirm that the correct API is being used. It separates two APIs by their credentials. The Team Chat API uses a user OAuth token. The Chatbot API uses a bot token plus a `robot_jid`. The Zoom plugin is partner-built and is published in Anthropic's knowledge-work-plugins repository on GitHub.